**Q: I've installed Claude for Manufacturing and have three bracket designs to choose between. Can I just ask "which design should we pick" instead of learning a command?**

Yes. That wording is one of the requests the plugin's trade-study-report skill is meant for. Its description lists five such phrasings: "compare these options," "write the trade study," "which design should we pick," "score these against the requirements," and "how sensitive is this decision to the weighting." The Claude for Manufacturing README says you don't need to memorize anything, because you describe what you need and the right skill picks it up. Have your matrix of criteria, weights, options and scores ready, since the skill turns that matrix and its analysis results into a scored comparison and a decision memo.